Getting Claude models set up and configured on Google Cloud can be done through the Agent Platform that Google Cloud provides. Developers who want instruction in that process, and who hold a Google Cloud account with access to the Agent Platform, can learn it from a Claude Academy course. That course is named "Claude on Google Cloud".